**Corrupt, protected, or old Office uploads in Inference hooks file checks**

Suppose a Claude Enterprise member uploads a damaged document, and the beta file check sends your AI security server a file frame. The file could hold a Microsoft Purview label, but its own condition blocks the read, so `sensitivity_labels.type` is `unreadable` with `reason` `damaged`. Rights protection or encryption can produce `encrypted`, though not always. Older binary Office files produce `legacy_binary` only when no label is readable, and otherwise `found`. Oversized label data or structure produces `too_large`, whatever the organization's file size limit. Inference hooks sends `null` when none of these apply.

```json
{ "type": "unreadable", "reason": "legacy_binary" }
```